Claude Enterprise audit logs don't move to Claude Desktop on 3P (Claude Desktop on a third-party provider), and the history import doesn't bring them over. An Owner or Primary Owner can export the past 180 days of audit logs before the organization is closed. An organization that uses customer-managed encryption keys uses the Compliance API instead of that export.